The last step of linking an Amazon S3 bucket to a workspace fails for a radio network's show-prep tool. The developer sees `already_registered`, a check she associated only with activation.

In the Claude Admin API, the attach request for External Storage, the customer-owned storage of Enterprise Frontier Safeguards (beta), can fail that check as well. Her next move depends on the field it failed for:

- **`safeguards_storage`:** apply the activation fix. If another Anthropic organization has used the AWS account, confirm Anthropic's setup file was deployed for this bucket and activate again. Otherwise, or if it still fails, register a new bucket name with its own key and roles.
- **`transcripts_storage`:** contact the Anthropic account team.

Where the IAM roles have fixed names, this failure at attach can also mean another organization has used the AWS account.